Workspaces are the subject of all four planning tools that the Adobe Workfront plugin offers in Claude. Two are named for retrieval: `planning_get_workspace` for a workspace and `planning_get_workspace_list` for a list of them. The other two are named for creation, with `planning_create_workspace` alongside `planning_create_workspace_from_template`, whose name refers to starting from a template.